**`ListenerConfig` has no filter fields**

`ListenerConfig`, the configuration type for listeners (event-driven TypeScript scripts) in the email-agent demo of Anthropic's claude-agent-sdk-demos repository, selects an event but contains no fields for filtering by sender, subject or anything else. Filtering belongs in the `handler` function: it tests the email, returns early if the test fails, and only afterwards calls methods on `context` to take action.

```typescript
export async function handler(email: Email, context: ListenerContext): Promise<void> {
  if (!email.from.includes("example@email.com")) return;

  await context.notify("Notification message", {
    priority: "high"
  });
}
```